The expiry on attached files in Claude for M365 began on September 15, 2026. On that date the add-in started setting an expiry on the files that it uploads to Anthropic for users with a Claude account sign-in. Earlier versions of the add-in set no expiry on what they uploaded. The expiry is 28 days from upload, except where Anthropic does not accept an expiry for the user's organization, in which case the add-in uploads the file without one.